Reviewing a pull request for a quilting-pattern assistant, a senior engineer spots three spellings of what seems to be one time-limit object, each from a different package. She asks which of them the Claude API client will accept.

Two of them are one thing. In the `anthropic` Python package, version 1.0 and later, `anthropic.Timeout` is `httpx2.Timeout`: a single class reachable under two names, since the SDK is built on the `httpx2` HTTP library. The third spelling, `httpx.Timeout` from the separate `httpx` package, is rejected or fails when the request is made.

```python
import anthropic
import httpx2

first = anthropic.Timeout(60.0, read=5.0, write=10.0, connect=2.0)
second = httpx2.Timeout(60.0, read=5.0, write=10.0, connect=2.0)  # same class

client = anthropic.Anthropic(timeout=first)
```

Writing `anthropic.Timeout` spares the file any import of an HTTP library.